**New to this. Claude for Healthcare needs to write data locally, so what do I have to allow in the sandbox, and do I repeat it for every subagent?**

One settings change is enough. Open `~/.claude/settings.json` and add the path `~/.claude/data/healthcare` to `sandbox.filesystem.allowWrite`. That path is the default parent directory under which the skills and bundled MCP servers of Anthropic's Claude for Healthcare plugin write their local data, each in a subfolder named for the component. The plugin's conventions file, `plugins/healthcare/CLAUDE.md` in the GitHub repository anthropics/healthcare, describes this as a step the user performs once. Subagents and Workflow workers inherit the setting, so there is nothing to repeat for them.